`.env` is the file from which the claude-quickstarts version of the road trip planner, a Claude Managed Agents example app, reads its configuration. The old version in claude-cookbooks used `.env.local`. Resource IDs were renamed in the same move: they now follow the pattern `CLAUDE_*` rather than `ROADTRIP_PLANNER_*`. Two of the new names are:

```
CLAUDE_VAULT_ID
CLAUDE_AGENT_ID
```